**Do my memory tool responses have to match Anthropic's strings character for character, or will the Claude API choke?**

An exact match isn't required. The behaviors and return strings specified for Claude's memory tool (`memory_20250818`) are recommendations. Claude reads whatever text you place in the `tool_result` block, so your application is free to word things differently when it has a reason to.

For instance, the recommended header for viewing a file is `Here's the content of {path} with line numbers:`, and you may return other text in its place.

Coverage is the firm part. Your client-side implementation must handle every memory command, including `view`, `create`, `str_replace` and `insert`. The flexibility applies to how you respond, not to which commands you support.